An internal tools engineer at a game studio is packaging a Claude Code plugin that calls the studio's build service. Each user must supply two things, the service's address and a personal token, and she wants a working template to copy.

The `userConfig` key of the plugin manifest, `.claude-plugin/plugin.json`, declares values that Claude Code collects from the user in a dialog. This manifest asks for both:

```json
{
  "name": "my-plugin",
  "userConfig": {
    "api_url": {
      "type": "string",
      "title": "API URL",
      "required": true,
      "description": "Base URL of your team's API"
    },
    "api_token": {
      "type": "string",
      "title": "API token",
      "required": true,
      "description": "Token for your team's API",
      "sensitive": true
    }
  }
}
```

Both options are required strings with a `title` used as the label and a `description` shown beneath it. Only `api_token` is marked `sensitive`, so its input is masked and its value goes to Claude Code's credential store instead of `settings.json`.